A path, a secret name, an ARN, or a key version's resource name can each identify the key that signs agent tokens in self-hosted Claude Managed Agents. A PEM private key's path belongs in `agent_identity.key_file`. A secret manager name, with the `secret_store.prefix` portion left off, belongs in `agent_identity.key_secret`. Both KMS identifiers belong in `agent_identity.kms_key.key`: the ARN when `kms_key.provider` is `aws_kms`, and a single version's resource name when it's `gcp_kms`. The server needs exactly one place for the key, so pick one option.